Starting a fresh internal dashboard, a platform engineer at an online bookstore wants a panel showing how much the company spends on the Claude API. A colleague hands him an old snippet that calls `GET /v1/organizations/cost_report` and suggests copying it.

He shouldn't build on that snippet. `GET /v1/organizations/cost_report`, called Get Cost Report, belongs to the legacy Usage and Cost API. For new integrations that report Claude API costs, the endpoint to use is `GET /v1/organizations/analytics/cost`, which is part of the Usage and Cost Analytics API. His dashboard is a new integration, so the spending panel should call that endpoint from the start.

The colleague's older job, which already depends on the legacy cost report, is a different case. It is an existing integration, and Anthropic's guide "Migrate from the Usage and Cost API" covers how to move it.